A language-school platform hosts its grammar tutor on Google Cloud. Teachers want each explanation linked to the coursebook page it rests on. The engineer setting up Claude sees two offerings, one managed by Anthropic and one managed by Google, and worries that choosing wrongly will cost her those page references.

That choice does not affect them. The relevant feature is citations, in which Claude's response carries the exact passages that support its claims. Citations are available through the Messages API with all models on Claude Models on Google Cloud (Anthropic managed) and equally on Claude Models on Google Cloud (Google managed). Both list the feature as stable, so she can decide between them on other grounds.

On either variant, she supplies the coursebook as a `document` block with citations enabled. A citation into a PDF has type `page_location` and includes `start_page_number` and `end_page_number`, the values teachers asked to see.